Roughly 12 designs per minute is the pace given for keeping Canva generation well below its cap of 100 requests per minute per token. The pattern is row by row: three candidates for one calendar row are sent in parallel, then Claude waits 30 seconds before starting the following row. Both the figure and the pattern come from the gotchas file of Anthropic's social-content-engine skill in the small-business plugin, where they apply to Step 6.